**We're a healthcare company and never connected email to Claude Tag. So if someone DMs Claude in Slack, it can't touch their inbox, right?**

It can, under one condition. The connectors members set up on their own claude.ai accounts, such as email or calendar, give Claude Tag (the Claude app for Slack) a second route to outside tools, separate from the ones admins add. When a member who has connected a Claude account sends Claude a one-to-one direct message, Claude runs on that member's own Claude account and is able to use those connectors. Since Claude Tag isn't covered by Anthropic's Business Associate Agreement, a healthcare organization should leave the **Allow direct messages** toggle off. An Owner sets it at `claude.ai/admin-settings/claude-tag` by selecting **Edit** on the **Direct messages** row.